Most nights, a bedtime-story app asks Claude only to write a short tale, with no functions attached. Its shared request builder nevertheless sets the tool choice to `none` on every call, and the developer has budgeted a few hundred hidden tokens per story just in case.

That reserve is unnecessary for those calls. On the Claude API, a request that provides no `tools` and has a tool choice of `none` uses 0 additional system prompt tokens.

The extra tokens belong to the tool use system prompt, which the API adds automatically to enable tool use. Its per-model counts assume at least one tool is provided. Should the app later pass a character-lookup tool while keeping `none`, the count applies: 286 tokens on Claude Sonnet 5.5, for example, the same figure as for `auto`.